Ravi's keyword rule at a bicycle shop tags any mail containing "payment" as money-related, including advertisements. He wants tags applied only when the judgment is confident.

The Finance Email Labeler, a TypeScript listener in the Claude Agent SDK email-agent demo (anthropics/claude-agent-sdk-demos), shows an AI-powered option for this, marked as applying "when callAgent is implemented". It sends the sender, subject and body to a Claude subagent with an object schema:

```typescript
const analysis = await context.callAgent({
  prompt: `Analyze this email and determine if it's finance-related:
           From: ${email.from}
           Subject: ${email.subject}
           Body: ${email.body}`,
  schema: {
    type: "object",
    properties: {
      isFinance: { type: "boolean" },
      category: { type: "string", enum: ["invoice", "payment", "statement"] },
      confidence: { type: "number" }
    }
  }
});

if (analysis.isFinance && analysis.confidence > 0.8) {
  await context.addLabel(email.messageId, "Finance");
  await context.addLabel(email.messageId, analysis.category);
}
```

Both the "Finance" label and the category label are added only when `isFinance` is true and `confidence` is above 0.8.